Two specialist helpers, one for soil reports and one for weather data, serve a vineyard-management agent that also takes advice from a stronger model. Its developer wants a concrete payload for switching to the newer orchestration type without losing any of the three.

In Claude Managed Agents (beta), the agent update that moves a `coordinator` agent to `multiagent_20261001` carries this block, with his own agent IDs swapped in:

```json
{
  "multiagent": {
    "type": "multiagent_20261001",
    "subagents": {
      "type": "enabled",
      "predefined_agents": [
        { "type": "agent", "id": "agent_01J8XkN5uT3vHpLqRfWdY2" },
        { "type": "agent", "id": "agent_01HqR2k7vXbZ9mNpL3wYcT" }
      ]
    },
    "advisor": { "type": "enabled", "model": "claude-opus-5-6" }
  }
}
```

`predefined_agents` lists the subagents the agent can call, and `advisor` names the model its primary thread consults. Because `workflows` and `subagents.inline_agents` are absent, both default to enabled, so the moved agent can also start workflow runs and define its own subagents. Amazon Bedrock does not take this type.